**Connector access layers in Claude Enterprise custom roles**

Connector permissions in Claude Enterprise custom roles determine whether a member can use a connected app, such as Slack or Jira, and each of its tools. Evaluation runs through four layers in a fixed order. First comes the role grant, which is "Always allow," "Always ask," or "Blocked." Second, grants are combined across all of the member's custom roles. Third, the organization-wide tool policy is applied. Last is the member's own setting. Role grants affect only members whose role is set to "Custom."